Two integrations at an insurance broker are about to connect to Claude Enterprise: a pipeline that logs organization events, and an eDiscovery tool that collects chats and files. The developer's first instinct is to tick every permission box so that nothing fails later.

With the Compliance API, each Compliance Access Key should carry the smallest set of scopes its integration needs. Scopes are the permissions selected when an owner creates the key in claude.ai.

The audit pipeline reads only the Activity Feed, so `read:compliance_activities` alone is enough. The eDiscovery tool reads chats and files, which falls under `read:compliance_user_data`. Since it never removes anything, `delete:compliance_user_data` stays unselected.

Ticking everything would give a logging job the power to read every covered conversation and to delete content permanently, neither of which it uses.